# Decision guide: choosing a wildcard for Claude Agent SDK permission rules

The Claude Agent SDK pre-approves tool calls through an allow option and blocks them through a deny option: `allowed_tools` and `disallowed_tools` in Python, `allowedTools` and `disallowedTools` in TypeScript. The two options treat tool-name globs differently. The examples here use Python.

**To block every tool**, put `"*"` in the deny list, where it matches all tools: `disallowed_tools=["*"]`.

**To block every MCP tool, whatever server provides it**, use `disallowed_tools=["mcp__*"]`. In a deny rule this pattern spans all servers.

**To approve all tools from one MCP server**, name that server. An allow rule takes a glob only after a literal `mcp__<server>__` prefix for a single server you configured. `mcp__puppeteer__*` covers every tool from the `puppeteer` server.

**To approve a family of tools from one server**, extend the prefix. `mcp__github__get_*` covers the `get_` tools from the `github` server.

```python
allowed_tools=["mcp__puppeteer__*", "mcp__github__get_*"]
```

**To approve every tool, or every MCP tool, with one glob**, there is no allow rule that does it. `allowed_tools=["*"]` and `allowed_tools=["mcp__*"]` name no server, so they are ignored and auto-approve nothing.

**To approve one kind of shell command**, use a scoped rule, in which the wildcard sits inside the parentheses and matches the call instead of the tool name. `Bash(npm test *)` auto-approves the calls that match it. The remaining `Bash` calls that need approval fall through to the permission mode, the session-wide setting that controls tool use.